**Q: Quick check: in the clinical-trial-protocol skill, an event rated only "Possible" still counts as related for reporting?**

Correct. The skill in Anthropic's healthcare plugin (anthropics/healthcare) rates an adverse event's relationship to the study intervention on five levels and folds them into two groups for reporting. Possible, Probable and Definite count as related; Not Related and Unlikely count as unrelated. The grouping matters because unexpected related serious adverse events (SAEs) require expedited FDA reporting. An unexpected SAE that the investigator attributes as Possible therefore requires expedited reporting, just as one attributed as Definite does.